Someone who needs the key terms, rent schedules, critical dates and risk flags from a commercial real estate lease can find a plugin for that job in the Claude marketplace. Its listing describes abstracting leases into those four categories, and it states that each term comes with a link to the clause it was drawn from, highlighted in the lease PDF. The plugin offering this is CREparser Lease Abstraction.